Standing in a customer's maintenance bay, a field sales rep snaps a picture of a drawing covered in pen notes and sends it back to the plant for pricing. She wonders whether a picture like that can go through the normal process at all. It can: a phone photo of a marked-up print is one of five arrival formats for a request for quotation (RFQ) recognized by the customer-inquiry-intake skill in Anthropic's Claude for Manufacturing plugin.

The skill gives Claude two instructions for this format. Claude extracts what is visible in the photo, and it marks the line for human review, so a person looks at that line item. A firm limit applies as well: Claude must never infer a tolerance from a drawing, and never from a photograph of one.